About 40 hours of training go to employees who build with Claude Code, compared with two hours for those learning only the basics of AI. Recurring sessions add to that: a lunch and learn every two weeks, and a gathering once a month for the most advanced users. These figures describe the program at TAMKO Building Products, an asphalt roofing manufacturer, as its Chairman and CEO David Humphreys reported them to Anthropic.